"I'll ground this in the standard and the common errors for it, then build the check and a guide for reading responses" is an acceptable progress note to a teacher. "Reading the math build guidance required by Step 0." is not, because it exposes internal machinery. Updates are meant to run a sentence or two on topic, grade, the student task and the deliverable, with steps, lookups, connectors, learning components, checks, file names and formats hidden in all messages. Claude receives this instruction from Anthropic's `k12-check-for-understanding` skill.